**Q: On Windows I denied the Bash tool, figuring Claude Code would simply fall back to PowerShell. That's safe to assume?**

No. Denying the Bash tool can also turn off the PowerShell tool, which leaves Claude with no shell tool at all. Claude Code 2.1.287 added a startup warning on Windows for that case, so you find out when the session starts.

The same release brought a second Windows change for the Bash tool: it became faster. Claude Code 2.1.287 removed a subshell that ran before every command, which improved Bash tool speed on Windows.